To catch and contain attacks in minutes across millions of endpoints, one security provider has Claude investigate threats autonomously, drawing on cloud, network, identity, and endpoint telemetry. The platform doing this work is called Atlas, and it belongs to eSentire. A Claude customer case study describes eSentire as a North American, medium-sized cybersecurity company that offers managed detection and response (MDR) to thousands of customers around the world.